Grant writers at a nonprofit use an agent that searches a funder database through a custom tool, which returns the address of each funder's guidelines page. The next step requires the agent to read that page, and the developer wants the step to be dependable.

On Claude Managed Agents (beta header `managed-agents-2026-04-01`), web fetch is supported with async tools, with one rule for URLs in results: a URL in a custom tool's result might not count as a URL that appeared in the session.

When the agent must fetch the guidelines page, the developer's code does two things in order. First, it checks that the URL is one that the application expects, for example by comparing it with the funder sites on file. Then it sends the URL in a `user.message`. An unexpected URL shouldn't be forwarded.